**Not copied to your storage**, in the **Safety Case and Transcript storage** setting of Enterprise Frontier Safeguards (in beta), means that Anthropic doesn't copy Safety Cases and Transcripts (readable copies of prompts and responses) to your storage. On Claude Platform the setting is optional. Without a bucket under it, your team gets Safety Cases only if your organization has access to the Safety Cases API.